The default rule in the Tres Finance ERP rule engine is the catch-all fallback for all account fields, and only one is allowed per integration. It is identified in two ways, depending on where it is written. The `upsertRule` mutation, which applies rules, uses `type: "DEFAULT"`. The `rules.json` file, where the `tres-erp-rule-suggestions` skill of the TRES Finance plugin for Claude Code stores approved rules, marks it with `"is_default": true`.